"Also update the changelog before you finish," types the end user, while an agent on Claude Opus 5.6 has tool calls in progress. The application wants this folded into the current work with no restart of the turn. Once the `user` message with the tool results is in `messages`, it passes the words along in a mid-conversation system message (`role: "system"`) of the Claude Messages API. Text from anyone other than that end user is not relayed. Claude Sonnet 5.5 and Claude Haiku 5.5 are excluded: there, the words go in a `text` block after the last `tool_result` in the same `user` message.